Claude IP allowlist changes do not reach a connected MCP tunnel client in Claude Enterprise right away. Anthropic checks the egress address when setup runs and when a tunnel client connects. A client that is already connected therefore picks up an allowlist change at its next connection, and that next connection happens within 24 hours. This applies to organizations that have a Claude IP allowlist.